**Q: We used the old Claude in Slack and liked it. Now that our workspace is paired for Claude Tag, can I flip a few channels back to the old version?**

No. The earlier per-user Claude in Slack is called Legacy in the Claude Tag admin console, and an admin can no longer switch a scope (the organization root, a workspace or a channel) to it. Legacy has also stopped answering in the channels of a Slack workspace paired for Claude Tag, which is Claude working in Slack channels on Team and Enterprise plans. One-to-one direct messages aren't affected. Group DMs are affected, because Claude Tag doesn't answer them in a workspace that's still set to Legacy. Organizations that never used the earlier Claude in Slack can ignore Legacy entirely.